**From task to method: managing Managed Agents sessions in Python**

Each housekeeping task on a Claude Managed Agents (beta) session maps to one Python SDK method. Reading the current status is `retrieve`, browsing many sessions is `list`, ending one with its history intact is `archive`, and erasing one for good is `delete`. All four live under `client.beta.sessions`. Because a `running` session can be neither archived nor deleted, a status check is a natural first step for an existing `session`:

```python
retrieved = client.beta.sessions.retrieve(session.id)
if retrieved.status == "idle":
    client.beta.sessions.archive(session.id)
```

An open workflow run can still cause a 400 error on an `idle` session.